In the Deal Desk workshop, a coordinator agent delegates M&A research to four sub-agents and consults a memory store for lessons from earlier deals. Entries for that store are among the workshop's shared seed assets. One of them describes the acquisition of Tessaro Controls, an invented mid-market PLC/SCADA vendor, marked as closed in 2024. That record lives at `production-ready-agent/seed/memories/tessaro.md` in anthropics/cwc-workshops on GitHub, the repository holding this sample app for the Claude Managed Agents API.